**Q: So is Claude the engine that does Stairwell's core malware detection?**

No. Core malware detection at Stairwell is handled by Maleval, the cybersecurity company's proprietary system. According to Anthropic's case study, Claude's role is to enhance the platform's ability to process and explain security threats. Claude does contribute to finding threats: the case study says it analyzes programs and files collected from customer systems, helping identify potentially malicious software that traditional security tools might miss. The division is that Maleval carries the core detection, while Claude adds analysis and explanation, including converting complex findings about suspicious file behaviors into clear summaries for security analysts.